A university student assembling her first Windows video-calling project has three problems in one afternoon. The compiler rejects her files, then it refuses to create an object of her event-handler class, and finally the program won't start because a library is missing.

The quick diagnostic checklist in the Zoom plugin's Zoom Video SDK Windows troubleshooting guide, found in Anthropic's knowledge-work-plugins repository, has a row for each. Build errors are likely caused by include order or missing headers, and the row points to a Build Errors page. An abstract class error likely means delegate methods are missing; delegate methods are the SDK callbacks her class has to implement. A "DLL not found" error means the DLLs were not copied, and the solution is to copy the SDK's `bin\` folder to the output directory.